Custom visuals are the Claude Sheets feature for making charts from a description. A user describes a chart and gets it right on the grid of the spreadsheet. Claude Sheets is the Claude feature that builds trackers, budgets and models as editable spreadsheets, and Anthropic named custom visuals among the features that users could newly use when it became generally available.